# The compaction block in the Claude API beta Messages API

Among the content blocks that the beta Create a Message endpoint (`POST /v1/messages`) can return is one with `type: "compaction"`. It is a summary that stands in for the messages it summarizes. Four fields describe it beyond the type.

`content` holds the summary text, or null. Whether null is possible depends on the signature. A block carrying a `signature`, which belongs to the compact-2026-09-04 beta, always has non-null content. An unsigned block has null content when no summary was produced. Such an empty block needs no special treatment: it can go back to the API exactly as it arrived, and the server ignores it.

`encrypted_content` is a string or null containing opaque metadata from prior compaction. The client round-trips it verbatim.

`signature` is optional and, when present as a string, is a signature over the summary. It too travels back verbatim together with the block.

`tool_changes` is optional as well. Under compact-2026-09-04 it is an array of `tool_addition` and `tool_removal` blocks. Applied to the request's `tools`, these entries yield the tool set that was in effect at the point where the summarized messages end. The block is to be returned unchanged, and if a caller sends `tool_changes` back as `null` or as `[]`, the field counts as absent.

```json
{
  "type": "compaction",
  "content": "The user and the assistant planned a database migration.",
  "encrypted_content": null,
  "signature": "<signature as returned>"
}
```

The example above is a signed block, so its summary text is guaranteed to be present; it has no `tool_changes` field.